**Q: I like the idea of Sentry issues becoming pull requests, but what stops the agent in `sentry-autofix/` from targeting the wrong repo or pushing more afterwards?**

The host keeps those decisions. In this Claude Managed Agents quickstart from Anthropic's claude-quickstarts repository, the host opens the pull request through a custom tool, so the repository, the base branch and the `Fixes` issue link are never the agent's to choose. Once the pull request is open, the host takes away the session's push access.

Before that point, a signed Sentry webhook starts one session per issue. The agent reads the stack trace and Seer's root cause analysis through the Sentry MCP server, using an `mcp_oauth` vault credential. It reproduces the bug with a failing test in the mounted repository and pushes a branch.